A valid token, the needed scopes and remaining rate-limit capacity are three things to confirm when a Zoom REST API request fails. Token validity and the presence of scopes together make up the authentication check. The rate-limit check consists of monitoring one header on the response, `X-RateLimit-Remaining`:

```javascript
const remaining = response.headers.get('X-RateLimit-Remaining');
```

Both checks belong to the troubleshooting checklist in the common-errors reference of the partner-built Zoom plugin, kept in anthropics/knowledge-work-plugins.